**Command for letting one specific contact message Claude through the Claude Code iMessage plugin?**

Use `/imessage:access`, the plugin's command for managing who can message the assistant. It covers pairing, allowlists (lists of approved contacts) and policy. To allowlist a contact, follow `allow` with that contact, shown here with the example phone number +15551234567:

```
/imessage:access allow +15551234567
```

The access mode is set with the `policy` form of the same command. This sets the mode to allowlist:

```
/imessage:access policy allowlist
```

Run these from the terminal, because the iMessage plugin accepts access control changes only through direct terminal invocation, never from incoming messages.